After a flaky network night, Kenji Markovic found three identically named access sets for Claude's Slack integration. His provisioning job resends any request that times out.

The duplicates come from how Create Bundle behaves in the beta Claude Tag API (`POST /v1/organizations/claude_tag/bundles`). A Bundle is a named set of access for Claude in a Slack channel or workspace, and names need not be unique: two Bundles can share a `display_name`. Resending the same request therefore produces a second Bundle instead of returning the first.

The safe pattern after a timeout or a 5xx error has three steps. Kenji's job should wait briefly, then list the organization's Bundles to see whether the new one exists, and only then decide whether to send the request again. The extras he already has can be deleted only in claude.ai.